**Moving to a catalog's new home when settings name the old one**

The open-source project that Zanele contributes to moved its Claude Code add-on catalog to a new repository. Her settings still list the old one, and Claude Code rejects the new address with `Cannot add marketplace "<name>": its source doesn't match its extraKnownMarketplaces entry in user or managed settings`.

That catalog is a marketplace, which Claude Code installs plugins from, and `extraKnownMarketplaces` is the setting that declares it along with a source. While the entry lists a different source, Claude Code refuses the add and registers nothing.

Zanele wants the new source, so she edits or removes the `extraKnownMarketplaces` entry in her user settings and then adds the marketplace again with `/plugin marketplace add` and the new source. If the entry turns out to be declared in managed settings, she asks her administrator instead.